**The gap between sending a task and listening for it (Managed Agents, Rust)**

Anything that a Claude Managed Agents (beta) session emits before the stream opens is not delivered on that stream. A Rust program that posts its prompt and connects afterwards can therefore miss whatever happened in between. Closing the gap is a matter of sequence. Run `let mut stream = events.stream(&session.id).await?;` on the handle from `client.beta().sessions().events()`. Next, send the event built by `BetaManagedAgentsEventParams::user_message("...")`. Finally, pull events in a loop with `stream.try_next().await?`.